**The sub-resources of a Claude Tag bundle in the Anthropic Go SDK**

A Claude Tag bundle is an organization-level resource identified by a bundle ID. The Anthropic Go SDK (anthropic-sdk-go) exposes it in beta as `client.Beta.Organization.ClaudeTag.Bundles`. Five sub-resources hang off that service: `Plugins`, `Repositories`, `Credentials`, `Domains` and `Targets`. Every one of their endpoints begins with `/v1/organizations/claude_tag/bundles/{bundle_id}/`.

The five fall into three shapes according to the methods they list.

The first shape is read and update only. `Plugins` has `Get` and `Update`, both on `/v1/organizations/claude_tag/bundles/{bundle_id}/plugins`. Each takes `ctx`, a `bundleID` string and a params struct, which is `anthropic.BetaOrganizationClaudeTagBundlePluginGetParams` for the read and `anthropic.BetaOrganizationClaudeTagBundlePluginUpdateParams` for the write. Both return `*anthropic.BetaClaudeTagBundlePlugins`. `Repositories` mirrors this on `/v1/organizations/claude_tag/bundles/{bundle_id}/repositories`: its `Get` accepts `anthropic.BetaOrganizationClaudeTagBundleRepositoryGetParams`, its `Update` accepts `anthropic.BetaOrganizationClaudeTagBundleRepositoryUpdateParams`, and both return `*anthropic.BetaClaudeTagBundleRepositories`.

The second shape is the full set. `Credentials` and `Domains` each list `New`, `Get`, `Update`, `List` and `Delete`.

The third shape belongs to `Targets` alone, which lists `New`, `Get`, `List` and `Delete` and has no `Update`.

One HTTP convention runs through the four sub-resources that do have an `Update` method. In `Plugins`, `Repositories`, `Credentials` and `Domains`, `Update` sends a POST to the same path that the matching `Get` reads with GET. Reading a bundle's plugins and changing them therefore use one URL and differ in the verb.